**Six months after launch, what maintenance does an eval for a Claude-based product actually need?**

Treat it as a living suite, meaning one that keeps changing after it is built. Three kinds of update keep it current:

1. **New cases.** When production shows a failure mode that the eval doesn't cover, add it as a case.
2. **Harder items.** When items have saturated, harden them.
3. **A re-calibrated judge.** When the judge that scores outputs drifts, calibrate it again.

This practice applies regardless of how the eval fared in its last audit, so a clean result is no reason to skip it.